What Claude searched for or executed during a session on a user's machine is reviewable, while the non-text results of those actions are not. A Claude Enterprise reviewer reading the local session transcript from the Claude Compliance API finds the query or code in the `input` of the tool call. Turning to the matching tool result, the reviewer sees no web search results or code execution tool output in non-text form, however many items there were. A single entry stands in for all of them: `[N non-text item(s) not shown]`.